The "Absent is not zero" file in Anthropic's Small Business plugin states that "one count disagreeing with another is a finding, not a rounding error." When two endpoints describe the same thing and differ by an order of magnitude, one of them is measuring something else. The skill should say which it used and why, rather than picking silently. In the file's example, Shopify's inventory report shows far fewer units sold than its sales report, so tracking looks switched off on most variants. Sales figures are then used for velocity and inventory figures only for stock on hand.